Average handle time (AHT) is the mean time a Claude support chatbot takes to resolve an inquiry. It varies widely with the complexity of the issues, so the general aim is relative: a lower AHT than human agents achieve. Deflection rate, its companion efficiency benchmark, is the percentage of customer inquiries that the chatbot handles successfully without human intervention. The typical aim there is 70–80 percent, again depending on how complex the inquiries are.